**Q: I uninstalled a sketchy Claude Code plugin but its files are still sitting in `~/.claude/plugins/cache/`. Did the uninstall fail?**

Leftover cache files are expected. Claude Code keeps an uninstalled plugin's files in that cache for a minimum of 14 days, and a background sweep clears them after that. There's one exception to know: if the plugin you removed was your last one, the orphaned directories remain until you install another plugin.

You don't have to wait. Delete the plugin's directory by hand at `~/.claude/plugins/cache/<marketplace>/<plugin>/`, filling in the marketplace it came from and its name. Also restart any Claude Code sessions that were open during the uninstall, since they still run the plugin.